**How does an MCP server tell the client who it is, given that the protocol is stateless?**

It identifies itself in its results. The Model Context Protocol (MCP) specification 2026-07-28 says servers SHOULD include `io.modelcontextprotocol/serverInfo` in the `_meta` of every result, unless specifically configured not to. The field has type `Implementation` and holds the server name and version, so the server is identified without relying on any prior connection state.

The field is not required, so a client may receive results without it. Its value is self-reported by the server and not verified by the protocol. It is intended for display, logging and debugging, and implementations SHOULD NOT rely on it for security decisions or use it to change client or server behavior.